**Why a selected model may not run in Claude Code**

Picking a model in Claude Code does not guarantee that the model is used. Availability, policy and software version can each stand in the way, and the message text shows which one applies.

*Availability.* When a model is not available to a user's account, Claude Code can move to a fallback model and announce it with `Switched to <fallback> because <model> is not available`. A related message concerns a provider deployment: `The model ... is not available on your <provider> deployment`. That message states its own fix, so the user should follow what it says.

*Policy.* Organization settings can rule a model out. Claude Code reports this as `Model ... is restricted by your organization's settings` or as `Model ... is not available. Your organization restricts model selection.` A hook named PreModelSwitch can also stop a change of model, which produces `Model switch ... blocked by a PreModelSwitch hook`.

*Version.* Sometimes the installed Claude Code is too old. A model can demand a newer release, as in `Claude Code ... does not support this model; version ... or newer is required`. Version requirements also come from other places: `Auto mode needs a newer version of Claude Code` comes from auto mode, while `Claude Code ... or later is required for your organization` and `Claude Code ... is older than the minimum version required by your organization's policy` come from the organization.

The phrase "is not available" occurs in both the availability and policy groups, so the words around it identify the cause.